# How long an end customer's ZDR eligibility lasts on Claude Platform

A company that builds on Claude can offer zero data retention (ZDR) to eligible end customers, meaning its own customers. It records eligibility as a mark, `efs_edc_20261119` in `policy_attestations`, on the end customer's user profile.

Eligibility is anchored to the moment of first service. If the end customer was eligible when the company first served them with ZDR, later removal from Anthropic's eligibility list doesn't take that away, unless Anthropic tells the company otherwise. Claude Opus 5.6 ties that moment to a date: the end customer must be eligible when first served with ZDR on or after February 1, 2027.

The profile that holds the mark is meant to be stable. Where a replacement can't be avoided, the limit is one change in any 30-day period, and the new profile gets its mark before any request carries its ID.

ZDR ends when the company stops sending that end customer's requests with ZDR. The mark may outlive it: it stays in place when the end customer also has Enterprise Frontier Safeguards through the company, and it is removed only otherwise. Removal, which follows the traffic change, is a beta update that sets the key to `null` under the same beta that created the mark. In the Python SDK:

```python
import anthropic

client = anthropic.Anthropic()

updated = client.beta.user_profiles.update(
    "uprof_011CZkZCu8hGbp5mYRQgUmz9",
    policy_attestations={"efs_edc_20261119": None},
    betas=["platform-efs-attestation-2026-11-05"],
)

print(updated.policy_attestations)
```

The returned `policy_attestations` no longer includes `efs_edc_20261119`.